**Why a user's message can show up twice in a chat view**

A chat view that draws a message when it is sent, and also draws everything from the Claude Managed Agents event stream, can show that message twice. The cause is the echo: the stream returns the client's own `user.message`, `user.interrupt`, `user.tool_confirmation`, `user.tool_result`, `user.custom_tool_result` and `user.define_outcome` events. Relying on the echo alone has gaps too. Nothing comes back for a `user.tool_confirmation` when its call closed first, or for a `user.interrupt` sent during a pause at the session budget.